Some caption and transcript behavior in Zoom meetings is set by server-side policy, so changes to the Meeting SDK's UI cannot fully suppress it on their own. That constraint matters when a developer hides captions and still sees the transcript, or wants captions enabled. Answers to such questions should split host or account policy from SDK UI control and state the limit, according to the partner-built Zoom plugin's reference "Forum-Derived Top Questions (Meeting SDK)".